Busy board members glance at a finance director's slide for a few seconds, and the heading "Revenue by Month" leaves them to work out the message themselves. The typography principles in the data-visualization skill of Anthropic's Data Analyst plugin say that a chart title should state the insight. The skill's own example fits this case: "Revenue grew 23% YoY" beats "Revenue by Month." The first wording reports the finding, while the second only names the data. Supporting details belong in the subtitle, which the skill uses for context such as the date range, the filters applied and the data source. The director would therefore write the actual result from her figures as the title, and state beneath it the period covered, any filters and where the numbers came from.